A Claude Max or Ultra subscriber can earn $10 in usage credits, valid for one year from receipt, when a friend they invited ends up paying for a plan. The friend has to be new to paid Claude and starts with 7 days of Pro, which turns into a subscription at the regular local Pro price if it isn't canceled. The invitation is one of the extra guest passes in the Holiday 2026 promotion, and it falls under the Guest Pass Terms.